**Q: We run our Zoom Video SDK bot on a headless Linux box and get no audio at all. What does the session-join example suggest for that?**

It recommends a virtual audio speaker. For no audio on headless Linux, the Video SDK session-join example in the partner-built Zoom plugin (Anthropic's knowledge-work-plugins repository) sets one on `session_context`, the `ZoomVideoSDKSessionContext` object that is passed to `joinSession`:

```cpp
session_context.virtualAudioSpeaker = new VirtualSpeaker();
```

There is a condition: you must have implemented a `VirtualSpeaker` class. The example's `main.cpp` includes this line commented out, with a note to uncomment it only if that class has been implemented. It sits in the step that configures the session context, before the bot joins.